**A startup check that keeps updating an unchanged agent**

Every time a service boots, it fetches its Claude Managed Agents agent, sees a mismatch with the configuration in its repository, and sends an update, although nobody edited anything. A likely cause is that the fetched agent carries defaults and extra fields the developer never sent. The remedy is a narrower comparison: only the fields you set count when deciding whether the agent needs an update.